**With the Agent Proxy blocking `all` dangerous cloud calls, is BigQuery effectively read-only for sessions?**

It isn't. On the self-hosted Agent Proxy, BigQuery queries and jobs pass the `read-only` type of `SELF_HOSTED_AGENT_PROXY_BLOCK_DANGEROUS_CLOUD_CALLS`, and with `all` too, so they can still write or export data. A job can write to any dataset or bucket that grants the proxy's Google Cloud identity write access.

Grant the identity no BigQuery roles beyond BigQuery Data Viewer and BigQuery Job User. Those two roles still allow exports, so use Google Cloud's VPC Service Controls to limit where data can go.